Approving a Smart Summary step takes a different method at each point in the Zoom plugin's example for the Zoom Meeting SDK for Windows, held in Anthropic's knowledge-work-plugins repository. A request to enable the summary is answered by `ContinueApprove()` on `IMeetingApproveEnableSmartSummaryHandler`, inside `onSmartSummaryEnableRequestReceived`. A request to start it is answered by `Approve()` on `IMeetingApproveStartSmartSummaryHandler`, inside `onSmartSummaryStartRequestReceived`. The enable action is answered by `Confirm()` on `IMeetingEnableSmartSummaryActionHandler`, inside `onSmartSummaryEnableActionCallback`.

```cpp
if (handler) handler->ContinueApprove();  // onSmartSummaryEnableRequestReceived
if (handler) handler->Approve();          // onSmartSummaryStartRequestReceived
if (handler) handler->Confirm();          // onSmartSummaryEnableActionCallback
```